`max_tokens` can be raised mid-loop to retry a truncated response in the Java and PHP versions of the Claude API's beta tool runner. Setting it through `setNextParams()` (Java) or `setMessagesParams()` (PHP) discards the cut-off message, and the next iteration tries again with the larger budget. The pattern starts at 1024 tokens, doubles up to a ceiling of 8192, and then breaks to accept the truncated response.

```java
long ceiling = 8192;
for (BetaMessage message : runner) {
    if (BetaStopReason.MAX_TOKENS.equals(message.stopReason().orElse(null))) {
        long current = runner.params().maxTokens();
        if (current >= ceiling) break;
        long doubled = Math.min(current * 2, ceiling);
        runner.setNextParams(runner.params().toBuilder().maxTokens(doubled).build());
    }
}
```